Restricting plugin marketplaces for a Claude Team or Enterprise organization reaches past claude.ai. The same lists govern Claude Code's marketplaces, Anthropic's official marketplace among them, and members' plugins installed there from an unpermitted marketplace no longer load. An Owner configures the restriction at **Organization settings > Claude Code**, under **Managed settings**, naming a GitHub repository like this:

```json
{ "source": "github", "repo": "your-org/approved-plugins" }
```

Repositories to allow go in `strictKnownMarketplaces`, repositories to block go in `blockedMarketplaces`, and the two keys can be used together.